# Recipe: a Python lookup table that rewrites legacy Haiku settings for Claude Haiku 5.5

Suppose many small jobs read their model and tool versions from configuration. One table can translate the values left over from Claude Haiku 3.5 and Claude Haiku 3. The code below is plain Python and makes no API call.

```python
MODEL_UPGRADES = {
    "claude-3-5-haiku-20241022": "claude-haiku-5-5",
    "claude-3-5-haiku-latest": "claude-haiku-5-5",
    "claude-3-haiku-20240307": "claude-haiku-5-5",
    "claude-3-5-haiku@20241022": "claude-haiku-5-5",
}
TOOL_UPGRADES = {
    "code_execution_20250522": "code_execution_20250825",
}
TEXT_EDITOR_VERSION = "text_editor_20250728"
TEXT_EDITOR_NAME = "str_replace_based_edit_tool"
```

**Model rows.** The first row is the dated Claude Haiku 3.5 ID, the second is its alias, and the third is Claude Haiku 3. The row with `@` is how Claude Models on Google Cloud (Google managed) names Claude Haiku 3.5, and it maps to the same new ID. Amazon Bedrock jobs are left out of the table. Give them the Claude Haiku 5.5 ID listed for Bedrock.

**Code execution row.** `code_execution_20250522` runs Python only. Claude Haiku 5.5 accepts `code_execution_20250825` and later versions, so a newer value is equally valid on the right-hand side.

**Text editor constants.** Jobs that use the text editor tool move to `text_editor_20250728`. Both constants matter, because that version goes by the tool name `str_replace_based_edit_tool`. It also lacks the `undo_edit` command, which no lookup table can restore. Review by hand any job that relies on it.

The table handles identifiers only. The changes that apply to Claude Haiku 4.5 code, such as the new thinking configuration, still have to be made in each job's Messages API requests.